**`video-player-container` in the Zoom Video SDK for web**

`video-player-container` is the element that the Zoom plugin's troubleshooting guide says to use for SDK video mounts. Its child `video-player`, `canvas` and `video` elements should be explicitly sized. This fixes self video rendering far down the page instead of in its tile, a symptom caused by a container CSS/DOM mismatch for the elements the SDK inserts.

```css
video-player-container video-player,
video-player-container canvas,
video-player-container video {
  width: 100%;
  height: 100%;
  display: block;
}
```